**Slow shell commands sit in the foreground of my Claude Code chat. Can they get pushed to the background after, say, 30 seconds?**

Use `CLAUDE_CODE_AUTO_BACKGROUND_TIMEOUT_MS`. Its value is the number of milliseconds after which a foreground Bash or PowerShell command in the main conversation moves to the background. For 30 seconds:

```bash
export CLAUDE_CODE_AUTO_BACKGROUND_TIMEOUT_MS="30000"
claude
```

The delay applies only if it comes sooner than the command's own timeout, so pick a value below that timeout. Claude Code leaves the variable unset by default, and the smallest value is `2000`, or two seconds.